**`&#xFFFD;` in Claude Code artifact HTML**

`&#xFFFD;` is how to write the replacement character `U+FFFD` in the HTML of a Claude Code artifact when you want it to appear on the page:

```html
&#xFFFD;
```

The literal character can't be used, because Claude Code refuses to publish a file whose text contains `U+FFFD`, which is usually left behind where an earlier edit or paste lost a character.